**`these lines are not for this kind of /etc`**

`these lines are not for this kind of /etc` is the stop signal printed by the check that opens the commands for building `/etc/claude-desktop-ssh.new`, the replacement settings folder on a Claude Desktop SSH host:

```bash
case $(stat -f -c %t /etc) in ef53 | 58465342 | 9123683e | 2fc12fc1) ;; *) echo "these lines are not for this kind of /etc"; false ;; esac
```

Don't continue the repair after seeing it. On an overlay or a share, as in most running containers, `mv` can copy and delete the folder instead of renaming it. Rebuild the image, or remake that layer, so that root makes the folder and its files as at the first setup.